**Building an MCP client. Do server prompts have to show up as slash commands?**

They don't. Prompts in the Model Context Protocol (MCP), the templates that servers expose to clients, are typically triggered through user-initiated commands in the user interface, and slash commands are one example of that pattern. Commands of this kind let users discover and invoke the available prompts naturally.

The protocol itself does not mandate any specific user interaction model, so as an implementor you are free to expose prompts through whatever interface pattern suits your needs. The design intent to keep in mind is that prompts are user-controlled: servers expose them so that the user can explicitly select one for use.